A recruiter at a staffing agency has a narrow target this week: heads of finance in Chicago who have held their current job for less than a year. Paging through profiles one at a time would take her days, and she wants to describe the people she needs and get a matching set back.

The Apollo.io connector for Claude handles searches of this shape. According to its Claude marketplace listing, it searches Apollo's database for people by four attributes: title, seniority, location, and time in role. Her request maps onto all four. "Finance" speaks to title, "head of" to seniority, "Chicago" to location, and "less than a year" to time in role. Apollo is a B2B sales intelligence and sales engagement platform, and the connector's tool list includes `apollo_search_people`.